`<frontend_aesthetics>` names a short block placed in the system prompt to keep Claude Sonnet 5 away from the generic look users call "AI slop." It lists what to avoid, then what to use:

```text
<frontend_aesthetics>
NEVER use generic AI-generated aesthetics like overused font families (Inter, Roboto, Arial, system fonts), cliched color schemes (particularly purple gradients on white or dark backgrounds), predictable layouts and component patterns, and cookie-cutter design that lacks context-specific character. Use unique fonts, cohesive colors and themes, and animations for effects and micro-interactions.
</frontend_aesthetics>
```

The banned items span fonts, color schemes, layouts, and designs without context-specific character.